**Four product managers, four formats**

At roadmap review, Grace, who heads product for an HR platform, receives four feedback summaries. One rates severity with numbers, another uses colors, and a third draws only on sales calls. She can't compare the areas, and the style guide she circulated goes unread.

Sharing a customized skill in Claude Cowork addresses this. One product manager customizes `/synthesize-research`, the Product Management plugin skill that turns interviews, surveys and feedback into structured insights. After that, it carries the team's severity scale, its standing sources and its brief format. Shared with teammates, the skill lets every product manager on the team cluster feedback the same way. Grace's roadmap review then reads one consistent Voice of Customer page, the one-page summary of feedback themes, no matter whose area it covers.